The Bajaj Finance connector for Claude gives users a view of their active loans inside a conversation with Claude. For those loans it shows the status, the EMI amounts (the equated monthly instalments) and the outstanding dues. The connector also covers Bajaj Finance Flexi loans, letting the user check their details, including the available withdrawal limits. These capabilities are described in the connector's listing in the Claude marketplace.